Claude Tag, Anthropic's @Claude product for Slack, accepts standing instructions. A standing instruction is set once, and from then on @Claude works under it without needing a mention, now or in the future. Examples Anthropic gives include watching a channel, running a weekly digest or other routines, flagging anything urgent and paging the right person.